An organization role change on Claude Platform alters a member's access to workspaces, the divisions that separate an organization's projects, environments or teams. Demoting an organization admin or billing member to user or developer removes access to all workspaces, apart from those where the member was manually assigned a role. Promotion works in the other direction: a user who becomes an admin or billing member gains automatic access to all workspaces.